**Which tool handles which Word-document job**

Five jobs map to five installs. Extracting text calls for pandoc (`sudo apt-get install pandoc`). Creating new documents relies on docx (`npm install -g docx`). Converting to PDF uses LibreOffice (`sudo apt-get install libreoffice`). Turning a PDF into images needs `pdftoppm` from Poppler (`sudo apt-get install poppler-utils`). Parsing XML securely is done with defusedxml (`pip install defusedxml`). Together these make up the required dependencies, installed when missing, of the DOCX skill for Claude shown in Anthropic's article "How to create Skills" from November 19, 2025.